"Always clarify which one before querying." That instruction applies when a single business term can refer to different things in a company's data. Reference files created with Anthropic's Data Analyst plugin name the ambiguous term and then give each meaning a bullet in this format:

```markdown
- **[MEANING_1]**: [DEFINITION] ([TABLE]: [ID_FIELD])
```

Each bullet pairs a definition with the table and ID field behind it. The list and the instruction form Entity Clarification, under Quick Reference in the data-context-extractor skill's domain template.